Now and then Yuki's terminal dashboard crashed with an uncaught exception just after printing an error message from the agent. Her code keeps a spare Claude Code process ready with `prewarm()`, which is alpha and needs TypeScript Agent SDK v0.3.282 or later. It hands that spare a prompt through `spare.claim()` and loops over the returned query with nothing around the loop.

The crash follows from how a refused claim ends. The query returned by `spare.claim()` first yields the error result and then throws. The `for await` loop therefore belongs inside `try`/`catch`:

```typescript
const claimedQuery = spare.claim({
  prompt: "What files are here?",
  options: { cwd: "/path/to/project" },
});

try {
  for await (const message of claimedQuery) {
    console.log(message);
  }
} catch (error) {
  console.error(`Session ended with an error: ${error}`);
}
```

With that change, the dashboard logs the ending of the session and keeps running.